**Annotated listing: an Anthropic Python SDK client that signs in with a Google identity**

The program below runs inside a Google Cloud workload and reaches the Claude API through Workload Identity Federation (WIF).

```python
import os
import anthropic
import google.auth.transport.requests
import google.oauth2.id_token
from anthropic import WorkloadIdentityCredentials

AUDIENCE = "https://api.anthropic.com"


def fetch_google_identity_token() -> str:
    request = google.auth.transport.requests.Request()
    return google.oauth2.id_token.fetch_id_token(request, AUDIENCE)


client = anthropic.Anthropic(
    credentials=WorkloadIdentityCredentials(
        identity_token_provider=fetch_google_identity_token,
        federation_rule_id=os.environ["ANTHROPIC_FEDERATION_RULE_ID"],
        organization_id=os.environ["ANTHROPIC_ORGANIZATION_ID"],
        service_account_id=os.environ["ANTHROPIC_SERVICE_ACCOUNT_ID"],
        workspace_id=os.environ.get("ANTHROPIC_WORKSPACE_ID"),
    ),
)

message = client.messages.create(
    model="claude-opus-5-6",
    max_tokens=1024,
    messages=[{"role": "user", "content": "Name three uses for a queue."}],
)
print(next(block.text for block in message.content if block.type == "text"))
```

**The provider function.** `fetch_google_identity_token` performs the first step of the WIF flow, obtaining a Google identity token. It builds a request object from `google.auth.transport.requests` and asks `google.oauth2.id_token` for a token whose audience is `https://api.anthropic.com`.

**The function is passed, not called.** `identity_token_provider` receives the function itself, with no parentheses. Google identity tokens last about 1 hour, so the SDK needs something it can invoke again. It calls the provider and repeats the exchange on its own before expiry.

**The credentials object.** `WorkloadIdentityCredentials` is imported from `anthropic` and goes into the client's `credentials` argument. Three IDs come from `os.environ[...]`, and the workspace ID is read with `os.environ.get`.

**The step that is not visible.** No line mentions `POST /v1/oauth/token`, because the SDK makes that exchange. A successful exchange yields an access token prefixed `sk-ant-oat01-` together with `expires_in` in seconds.

**The request.** `client.messages.create` is written as usual, here with `claude-opus-5-6`, and it is sent with the access token that the exchange produced.